Cut-off employee handbooks keep turning up in an HR software company's weekly bulk run, and today the fix is to regenerate each one from the first page. The developer wants the option to continue them instead.

Resumable Messages (beta) lets a request in the Message Batches API pause and be continued in a later batch. Setup has two parts. The first is the `resumption-2026-10-08` beta header, sent at the creation of each batch, follow-up batches included; SDK users call the beta batch methods. The second is a `resumption` field inside the `params` of every request that might need continuing:

```json
{
  "model": "claude-opus-5-6",
  "max_tokens": 32768,
  "messages": [
    { "role": "user", "content": "Draft the warehouse staff handbook." }
  ],
  "resumption": { "type": "enabled" }
}
```

The header belongs to the batch and the field belongs to the individual request, so the developer adds the field to each handbook request separately.